**Reference notes: small union types in Managed Agents on Amazon Bedrock**

A union type lists the variants that a value may take. In the beta Managed Agents API on Amazon Bedrock, five of the types that accompany the session event endpoints have three variants or fewer. They are grouped here by count.

**One variant**

- `BetaManagedAgentsBedrockImageSource` describes the source of an image. Base64 is the only choice, through `BetaManagedAgentsBase64ImageSource`.
- `BetaManagedAgentsBedrockMCPElicitationRequest` is a request that an MCP server makes to the person who created the session. Its sole variant is `BetaManagedAgentsBedrockMCPElicitationURLRequest`.

**Two variants**

- `BetaManagedAgentsBedrockDocumentSource` describes the source of a document. It is either `BetaManagedAgentsBase64DocumentSource` or `BetaManagedAgentsPlainTextDocumentSource`. Documents thus have a plain text option that images lack.

**Three variants**

- `BetaManagedAgentsBedrockUserContentBlock` is a content block in a user message. The block can be `text` (`BetaManagedAgentsTextBlock`), `image` (`BetaManagedAgentsBedrockImageBlock`) or `document` (`BetaManagedAgentsBedrockDocumentBlock`).
- `BetaManagedAgentsBedrockMCPElicitationResponse` is an answer to an MCP server's request. The answer is an accept (`BetaManagedAgentsBedrockMCPElicitationAccept`), a decline (`BetaManagedAgentsBedrockMCPElicitationDecline`) or a cancel (`BetaManagedAgentsBedrockMCPElicitationCancel`).

The two elicitation types form a pair. The request runs from the MCP server to the session's creator in a single form, and the response answers it in one of three.